**Q: We're automating onboarding with a small Go service. Does the Anthropic Go SDK let me invite someone to our organization and look that invitation up afterwards?**

Yes, both operations are on `client.Organization.Invites`. Creating an invite is `New`, which accepts an `anthropic.OrganizationInviteNewParams` body and sends POST /v1/organizations/invites. Fetching an existing one is `Get`, which accepts the invite ID as a string and sends GET /v1/organizations/invites/{invite_id}.

```go
// client is your SDK client; ctx is a context.Context.
var body anthropic.OrganizationInviteNewParams // fill in before calling
invite, err := client.Organization.Invites.New(ctx, body)

fetched, err := client.Organization.Invites.Get(ctx, inviteID)
```

The two methods share a return type, `*anthropic.OrganizationInvite`, so a helper function that handles an invite works on the result of either call. `Get` has no params argument, only the context and the ID.